**Q: Our platform lead wants the rotation schedule for the secret that Workload Identity Federation uses. Which secret would that be?**

There isn't one. With Workload Identity Federation for the Claude API, you have no static secrets to mint, store in CI, rotate, or leak.

Your workload obtains a signed JWT (JSON Web Token) from its own identity provider and presents it to Anthropic. Anthropic validates that JWT against the trust rules you configured in the Claude Console. If the JWT passes, Anthropic returns a short-lived Anthropic access token bound to a service account, which is a named, non-human identity in your organization.

Short-lived tokens limit the harm from a leak, but federation isn't a complete security solution by itself. Its strength depends on the identity provider that signs the JWT.